**Making a workspace member an admin from the shell**

To promote a workspace member to admin, set the shell variables `WORKSPACE_ID`, `USER_ID` and `ANTHROPIC_API_KEY`, then run:

```bash
curl https://api.anthropic.com/v1/organizations/workspaces/$WORKSPACE_ID/members/$USER_ID \
    -H 'Content-Type: application/json' \
    -H 'anthropic-version: 2026-10-21' \
    -H "Authorization: Bearer $ANTHROPIC_API_KEY" \
    -d '{
          "workspace_role": "workspace_admin"
        }'
```

The JSON body names `workspace_admin` as the new role, and the `Authorization` header carries the API key after the word `Bearer`. This request goes to the Claude API's Update Workspace Member endpoint.